**Get, Update and Archive Federation Issuer**

Get Federation Issuer, Update Federation Issuer and Archive Federation Issuer are the beta endpoints of the Claude API that act on a single federation issuer. Retrieval uses `GET` and updating uses `POST` on the issuer's path, while archiving adds `/archive`:

```
GET /v1/organizations/federation_issuers/{federation_issuer_id}
POST /v1/organizations/federation_issuers/{federation_issuer_id}
POST /v1/organizations/federation_issuers/{federation_issuer_id}/archive
```

All three require an OAuth access token with the `org:admin` scope and do not accept Admin API keys.